**We're porting an agent from the TypeScript Claude Agent SDK to Python. Our `SessionStart` and `SessionEnd` callbacks should carry over one to one, right?**

Those two won't. TypeScript lets you register `SessionStart` and `SessionEnd` as SDK callback hooks, but the Python SDK's `HookEvent` type omits both events, so they can't be registered as callbacks there.

In Python they exist only as shell command hooks, which you define in a settings file such as `.claude/settings.json`. If you set the `setting_sources` option, include the source that holds those hooks so that they load. For initialization logic that has to run as a Python callback, trigger it on the first message from `client.receive_response()`.